`agent-sdk-verifier-py` and `agent-sdk-verifier-ts`, the verifier agents of Anthropic's Agent SDK Development Plugin, are intended for three moments: after a new SDK project is created, after an existing SDK application is modified, and before an application is deployed. The one matching the project's language runs automatically once `/new-sdk-app` has created a project. A user can also trigger them by asking:

```
"Verify my Python Agent SDK application"
"Verify my TypeScript Agent SDK application"
"Check if my SDK app follows best practices"
```